Whether a secondary endpoint's analysis hinges on what the primary endpoint shows is something a trial protocol should note endpoint by endpoint. The same goes for what the measurement is, how it is calculated when that is not obvious, whether its scale is nominal/binary/categorical, ordinal or interval, and whether it is taken as a single endpoint/summary measure or as a repeated measure. These instructions come from Section 9.4.3, Analysis of the Secondary Endpoint(s), in the FDA clinical protocol template carried by the clinical-trial-protocol skill in anthropics/healthcare, Anthropic's GitHub repository.